`CLAUDE_CODE_CERT_STORE` is the Claude Code environment variable that selects which certificate sources are trusted. Its value is a comma-separated list, and two entries are recognized: `bundled` means the Mozilla CA (Certificate Authority) set shipped with Claude Code, and `system` means the operating system trust store. The default is `bundled,system`. For terminal sessions, the variable can also go in the `env` block of `~/.claude/settings.json`:

```json
{
  "env": {
    "CLAUDE_CODE_CERT_STORE": "bundled,system"
  }
}
```